Ken cleans up a mixed fleet of Macs and Windows PCs. On one PC he emptied `%APPDATA%\Claude` and later found similar data elsewhere on the disk.

He was looking for the Claude Desktop data folder, one of the places the Code tab stores data. On macOS it is `~/Library/Application Support/Claude`. On Windows, Claude Desktop can leave an older copy behind when it moves its data to another folder, so Ken should check every one of these:

* `%APPDATA%\Claude`
* `%LOCALAPPDATA%\Claude-Data`, along with the folders inside it
* for the installer downloaded from Anthropic: `LocalCache\Roaming\Claude` and `LocalCache\Local\Claude-Data` in `%LOCALAPPDATA%\Packages\Claude_pzs8sxrjxfjjc`
* for the Microsoft Store: `LocalCache\Roaming\Claude` and `LocalCache\Local\Claude-Data` in `%LOCALAPPDATA%\Packages\AnthropicPBC.Claude_fnn82j28hfe8t`

Clearing a single Windows folder can miss a copy in another of these locations.